EFS encryption works with either of two keys. Under the Enterprise Frontier Safeguards beta, Sealed Safety Data (a Claude organization's prompts, responses, and model reasoning) can be encrypted using your key, which is the recommended choice, or an Anthropic-managed key. The same two key types are available on Anthropic managed, the default option. There, the key is one of the things that Enterprise Data Controls covers.